**Q: Client has no IPS. What does `/portfolio-rebalance-review` measure drift and risk against?**

It moves down a fixed list. The portfolio-rebalance-review skill in Anthropic's Claude for Financial Advisors plugin picks the governing reference for a drift, risk or concentration figure in this order:

1. The band in the client's IPS (investment policy statement).
2. The risk profile of the model portfolio assigned to the household.
3. A risk tolerance the household has actually stated, captured in meeting notes by the meeting-intelligence tool or the CRM.

Without an IPS, Claude tries the second and then the third. If none of the three is on file, the skill tells Claude to write "no stated reference on file". Showing the figure bare is not allowed, and neither is inventing a reference for it.